**Surely removing a memory leaves nothing in the history, since there's no new text to snapshot?**

A deletion does get its own entry. In Claude Managed Agents memory stores (public beta), every mutation creates an immutable memory version, and the version's `operation` field says what happened. Calling `memories.create` at a new path records `"created"`, and calling `memories.delete` records `"deleted"`. In the Python SDK, with `store` as an existing memory store:

```python
mem = client.beta.memory_stores.memories.create(
    store.id,
    path="/preferences/formatting.md",
    content="Always use tabs, not spaces.",
)  # version with operation "created"

client.beta.memory_stores.memories.delete(mem.id, memory_store_id=store.id)
# version with operation "deleted"
```

Because `memory_versions.list` can filter on `operation`, asking for `"deleted"` gives you the removals in a store.